Before building a new API or endpoint, a developer may want to know whether one already exists, or what APIs the organization already has. The Treblle plugin for Claude includes a component that answers both questions by checking Treblle. A user who is about to build, add, design or scaffold is the case that its description names for using it, and the component is called api-discovery.